Rosa maintains a support assistant for a bicycle rental company. A customer complained that the assistant had the wrong frame size on file, and Rosa wanted to read the one stored note about that customer without paging through everything else her system had saved.

The Claude API has an endpoint for this, Retrieve a Memory, which belongs to the beta part of the API reference. A memory is a text document at a path inside a memory store. The endpoint fetches exactly one of them:

```
GET /v1/memory_stores/{memory_store_id}/memories/{memory_id}
```

Rosa fills in the ID of the store and the ID of the memory she wants to inspect, sends a GET request, and receives that single memory back. Because the endpoint is in beta, the example request for it carries the header `anthropic-beta: agent-memory-2026-07-22`.